**Code review: summarizing Microsoft Entra changes from Claude Enterprise audit logs (Python)**

The function below takes rows from a Claude Enterprise audit log export, already parsed into Python dictionaries keyed by column name. Audit logs exist for Enterprise organizations only.

```python
def summarize(row):
    if row["event"].startswith("org_"):
        info = row["event_info"]
        return row["entity_info"]["uuid"], info["signer_oid_hash"]
```

**Comment 1: the entity lookup is wrong.** `org_entra_tenant_linked` and `org_entra_tenant_unlinked`, both listed with a date added of 2026-11-23, have no entity type (n/a). Identify the tenant by `entra_tenant_id` in `event_info`, which both events carry.

**Comment 2: the two events have different fields.** The linked event, written when a Microsoft Entra tenant is connected to the organization, also includes `signer_oid_hash`, a hash identifying the Microsoft account that signed in, and `role_template_id`, the ID of that account's Microsoft Entra role. The unlinked event, written when a tenant is disconnected, lists the tenant ID alone.

**Comment 3: the prefix test is too broad.** It also matches `org_domain_add_initiated`, the event added on 2024-09-04 for the start of domain capture, which has neither event info fields nor an entity type.

Suggested revision:

```python
def summarize(row):
    event = row["event"]
    if event == "org_entra_tenant_linked":
        info = row["event_info"]
        return (event, info["entra_tenant_id"],
                info["signer_oid_hash"], info["role_template_id"])
    if event == "org_entra_tenant_unlinked":
        return event, row["event_info"]["entra_tenant_id"]
    return None
```

Matching exact event names means each branch reads only the fields that its event defines.